The tokenizer change in Claude Haiku 5.5 alters token counts and leaves the structure of Claude API requests and responses alone, since that structure doesn't depend on the tokenizer. What does change is every quantity a developer measures or budgets in tokens, such as prompt sizes, `max_tokens` values and cost estimates. The same text counts as approximately 30 percent more tokens than on Claude Haiku 4.5. Claude Haiku 5.5 has other changes that do require code edits, such as assistant message prefill returning an error, but those are separate from the tokenizer.